Monetary amounts held as `double` and statuses held as single characters mark the legacy side of an illustrative insurance claims migration. The C code includes these lines, the last three from its `ClaimRecord` struct:

```c
#define APPROVED 'A'
#define DENIED 'D'
#define PENDING 'P'

    double      claim_amount;
    double      deductible;
    double      coverage_limit;
```

After translation to Java, the amounts become fields such as `private BigDecimal claimAmount;` and the status becomes `private ClaimStatus approvalStatus;`. They sit in a `ClaimRecord` annotated `@Data` and `@Builder`, inside a `@Service` and `@Transactional` class named `ClaimProcessingService`, as shown in Anthropic's Code Modernization Playbook.